Seven Claude workspaces serve a home-brewing recipe marketplace, encrypted by two keys that the company holds. A notice arrives that one key is being refused, and the developer needs to know which storefront features depend on it.

The `external_key.failed` event from organization webhooks (Claude API, beta, header `webhooks-2026-10-07`) won't say. Several workspaces can share one customer-managed encryption key, so the event carries the key's ID in `data.id` and names no workspace. The failure email that Anthropic usually sends names workspaces that the key management service recently refused, but that list might be incomplete.

The complete answer comes from the workspace list:

1. List the organization's workspaces with `include_default=true`.
2. Keep those whose `external_key_id` equals the `ekey_` value from `data.id`.

Each match then gets its own Messages API test request, sent with an API key that can act in that workspace.